Research preview access to MCP tunnels in Claude Enterprise doesn't carry over to the current offering. The page of a research preview tunnel in **Organization settings > Tunnels** reveals the organization's status: a **Beta** badge or a **Beta token** appears when the organization has access. When neither one appears, the organization asks its Anthropic account team for access to MCP tunnels.